A procurement officer at a logistics firm was asked to record the legal terms of a software library before the engineering team built on it. The team wanted to use the Claude Agent SDK for TypeScript, a library for programmatically building AI agents with Claude Code's capabilities, installed with:

```sh
npm install @anthropic-ai/claude-agent-sdk
```

The terms are in the LICENSE.md file of the GitHub repository anthropics/claude-agent-sdk-typescript. It reads: "© Anthropic PBC. All rights reserved. Use is subject to Anthropic's Commercial Terms of Service."

She entered Anthropic PBC as the copyright holder and noted that all rights are reserved. For the governing agreement she listed Anthropic's Commercial Terms of Service. The license file links to that document at https://www.anthropic.com/legal/commercial-terms, so that was the page she opened to read the conditions of use.